**Case study: a well-meant bug fix under anthropic-sdk-ruby's REVIEW.md**

Consider a hypothetical fix to the Anthropic SDK for Ruby. A contributor writes out the known members of an enum by hand, then raises a descriptive error whenever an API response holds any other value. The edit touches one of two places where the same parsing logic appears, and it comes without tests. REVIEW.md would have the reviewer raise five Important findings.

The first concerns the check itself. It is a new runtime check of an API response, and the code could go on without it. REVIEW.md rejects clearer errors for values that would fail anyway, idiom and robustness as reasons. The same rule covers checks of a model's tool input and type checks of input the caller's types cover, even where the language doesn't enforce types. None of its exemptions fits this fix. They are a null check on an optional value, a value deciding a security or permission question, a tool runner parsing tool input into the tool's declared type, and reading into an error body that may not be an object where the read would otherwise throw (with the fields passed through as-is).

Second, the code now fails on an enum member that this version does not know, and REVIEW.md treats unknown union variants and fields the same way.

Third, the hand-written list duplicates what generated code carries, a missed member would cause a bug, and no tripwire test exists to catch the miss.

The fourth finding is that the fix reached one copy of logic that exists more than once. The fifth is that behavior changed with no test that fails before the change and passes after.